An entry older than the day the API was switched on can look like a mistake, because Anthropic's Compliance API starts recording at first enablement and leaves prior activity out. Such an entry in the Activity Feed is explained by Access Transparency events. For enrolled organizations, these are captured whether or not the Compliance API is on, which makes them the exception to the no-backfill rule.